An exchange-rate table has to accompany the prompt "Convert this amount and reply with the figure alone." With Claude Sonnet 5.6 on the Messages API, the table belongs at the top of that same user message, ahead of the question. Sending it, or any instructions, in a system-role entry right behind a result-only calculation question can produce an incorrect answer on this model. The behavior is a known limitation of mid-conversation system messages on Claude Sonnet 5.6.